Priya has merged work, triaged bugs and joined discussions in the Model Context Protocol (MCP) project, and she is drafting a long email asking to be officially recognized. A structured form exists for this: the Member nomination checklist in SEP-2148, the MCP Contributor Ladder (created 2026-01-15, status Final).

```
**Nominee:** [GitHub handle]
**Sponsors:** [GitHub handles]
  - **Organizations represented:** [Must be 2+ different orgs among sponsors]

**Contributions:**
- [ ] Link to merged PR(s)
- [ ] Link to issues filed/triaged
- [ ] Link to discussions participated in
- [ ] Duration of participation: [X months]

**Sponsor Attestations:**
Sponsors confirm
- [ ] Sponsors confirm nominee demonstrates community values
- [ ] Sponsors confirm nominee demonstrates sustained engagement
```

Priya supplies GitHub handles, links as evidence, and her participation time in months. Her sponsors, the people backing her, must represent two or more different organizations, and they attest to her community values and sustained engagement.